**Resuming a claude.ai session or finding one by branch in VS Code**

OAuth users working in VS Code became able to look through their sessions from claude.ai and resume them on February 6, 2026; the feature was called remote sessions. Locating a session also got easier that day, since the session picker gained git branch and message count details plus search by branch name. Claude Code 2.1.33 was the release responsible.